**How to upgrade a React Native app built on the Zoom Video SDK**

The Zoom plugin, a partner-built Claude plugin in Anthropic's knowledge-work-plugins repository on GitHub, helps plan, build and debug Zoom integrations. Its Video SDK skill includes a React Native troubleshooting guide called "Version Drift". The guide's starting point is that three things may drift independently, meaning each may change out of step with the others: the React Native wrapper, the native Video SDKs, and the docs. For an upgrade, the guide sets out five steps.

**Step 1. Look at the wrapper.** Compare the version of the wrapper package and the type signatures that it exports.

**Step 2. Check names and constants.** Go back over the join config and property names, and re-check the enum constants.

**Step 3. Run the whole lifecycle again.** The guide asks for a re-test of the full sequence, written in this order:

```
init -> join -> media/helper calls -> leave -> cleanup
```

The test starts with initialization and joining, continues through the media and helper calls, and does not end until the app has left and cleaned up.

**Step 4. Revisit the listeners.** Re-validate the event types that the app's listeners use.

**Step 5. Test both platforms.** Re-run smoke tests, the quick checks that basic functions still work, on iOS and on Android. The guide names both platforms, so a pass on one of them alone does not complete the checklist.